**Q: Where can I see what a Claude Approvals classifier answered on a pull request?**

Look at Claude's comment on the pull request, under the heading **Classifier results**. A classifier answers a question about the change, such as how risky it is, and the rule that names it uses that answer to help decide who has to approve. The comment shows the answer that fed that decision.

There is one exception. An answer doesn't show under **Classifier results** when a `reuse` condition reads it. `reuse` is the part of a policy that says what continues to count after a push. Claude Approvals is in public beta, for organizations on Team and Enterprise plans.